**Q: Why do I have to pass a string like `managed-agents-2026-04-01` at all? I assumed an API exposes everything by default.**

Some Claude Platform functionality isn't part of the standard API yet. That string is a beta header, and beta headers are how you reach experimental features and new model capabilities ahead of their inclusion in the standard API.

`managed-agents-2026-04-01` is the header for Claude Managed Agents. It is required for outcomes, for example, a beta feature where you define the finished result and the agent iterates toward it. In the Python SDK, a request that lists a session's files by `scope_id` needs the header too and supplies it through `betas`:

```python
files = client.beta.files.list(scope_id=session.id, betas=["managed-agents-2026-04-01"])
```